**Question.** What's with the colon in front of the quoted model name in the Ruby streaming example for Claude? Typo? I'd like to copy the request exactly.

**Answer.** It's intentional. `:"claude-opus-5-6"` is a Ruby symbol, written with quotes because the name contains hyphens. The Anthropic Ruby SDK's streaming example for the Claude API sends this request:

```ruby
stream = client.messages.stream(
  model: :"claude-opus-5-6",
  max_tokens: 64000,
  messages: [{ role: "user", content: "Write a haiku" }]
)
```

It passes three arguments: the model `claude-opus-5-6` as a symbol, `max_tokens: 64000`, and a `messages:` array with one user message reading "Write a haiku". The method is `client.messages.stream`; `client.messages.create(..., stream: true)` raises `ArgumentError`. To see the haiku as it arrives, follow the request with `stream.text.each { |text| print(text) }`.